Exposing a C# method to Claude as a tool requires a description for Claude and code for the SDK to execute. The description is a `BetaTool` with a name, description and `InputSchema`, whose `Properties` is a `Dictionary<string, JsonElement>`. The code is an async `Run` delegate. Both go into a `BetaRunnableTool`, which you pass after the request parameters to `client.Beta.Messages.ToolRunner`, the Claude API's beta tool runner. `CallExternalWeatherService` is application code.

```csharp
var client = new AnthropicClient();

var getWeatherTool = new BetaRunnableTool
{
    Name = "get_weather",
    Definition = new BetaTool
    {
        Name = "get_weather",
        Description = "Get the current weather in a given location.",
        InputSchema = new InputSchema
        {
            Properties = new Dictionary<string, JsonElement>
            {
                ["location"] = JsonSerializer.SerializeToElement(new { type = "string" }),
            },
            Required = ["location"],
        },
    },
    Run = async (toolUse, cancellationToken) =>
        await CallExternalWeatherService(
            toolUse.Input["location"].GetString()!,
            cancellationToken
        ),
};

var messageCreateParams = new MessageCreateParams
{
    Model = Model.ClaudeOpus5_6,
    MaxTokens = 1024,
    Messages = [new BetaUserMessageParam { Content = "Is it raining in Lisbon?" }],
};

var runner = client.Beta.Messages.ToolRunner(messageCreateParams, [getWeatherTool]);
Console.WriteLine(await runner.RunUntilDoneAsync());
```